**Q: Scheduled Zoom reporting job, strict retry rules. Which skill in the Claude Zoom plugin?**

Use `zoom-rest-api`. The decision matrix in the "APIs vs MCP Routing" guide, part of the partner-built Zoom plugin in Anthropic's `knowledge-work-plugins` repository, sends this category of work to that skill. The category covers deterministic automation, configuration, reporting, scheduled jobs, and strict retries or error handling, so your job matches it on three counts.

The guide's stated reason is control: the REST API gives you direct control over requests, retries and idempotency. The other single-skill route in the same matrix, `zoom-mcp`, is meant for AI interaction and dynamic tool discovery, where an agent chooses the tools.